The 4.6 models, Claude Opus 4.6 and Claude Sonnet 4.6, cannot give guidance when Claude Haiku 5.5 or Claude Sonnet 5 is running the task. Fifteen other models can: Haiku 5.5 (`claude-haiku-5-5`), Sonnet 5, 5.5 and 5.6, Opus 4.7, 4.8, 5, 5.5 and 5.6, and Mythos and Fable 5, 5.1 and 5.2. This applies to the advisor tool (beta, type `advisor_20260301`) of the Claude Messages API, where the task-running model is called the executor and the guiding model the advisor. Unsupported pairs fail with `400 invalid_request_error`.